**Session timed out in Claude Desktop (Claude for Government). How do I get back in, and did I lose my conversations?**

Your conversations are not lost, because your chats stay on your computer. To reconnect, select the **Sign in again** button in Claude Desktop. Your browser opens, and you finish signing in there rather than inside the app. Once that sign-in is complete, Claude Desktop reconnects. You will see this prompt when a Claude for Government session in the app ends after a period of inactivity, the length of which your agency sets. If the app still isn't working after you sign in, your IT help desk handles questions about it.